Sending app notifications through the Zoom Marketplace API means calling `POST /app/notifications`, an endpoint whose operation ID is `Sendappnotifications`. Reading a user's custom field values is a different call, `GET /marketplace/app/custom_fields`, identified as `getCustomFieldValues`. The API's base URL is `https://api.zoom.us/v2`, and both endpoints are recorded in `marketplace-apps.md`, the Marketplace inventory included with the Zoom plugin for Claude.